**How a non-lawyer gets from review to "Clear to send" with hiring-review**

The hiring-review skill in Anthropic's employment-legal plugin gives each offer an overall verdict of "Clear to send", "Changes needed" or "Escalate". Users whose role is configured as Non-lawyer, under `## Who's using this` in `~/.claude/plugins/config/claude-for-legal/employment-legal/CLAUDE.md`, pass through an extra gate.

1. **Read the review.** Below the verdict are sections on jurisdiction, classification (exempt or non-exempt), restrictive covenants, jurisdiction-specific requirements, the offer letter and action items. Check the jurisdiction-assumption note: the review follows the rules of the employee's work jurisdiction and may not apply as written if the work location changes or the role spans jurisdictions.
2. **Expect the attorney question.** Before producing "Clear to send" or a final letter for signature, the skill has Claude ask whether an attorney has reviewed the offer. The reason given is that the letter is a contract, and restrictive covenants, classification and jurisdiction-specific terms are difficult to reset once sent.
3. **If the answer is no, take the brief to an attorney.** It covers the candidate, role and jurisdiction, the classification call and why, the covenants and their enforceability, applicable local requirements, open questions, and questions to ask. It also lists what could go wrong: misclassification liability, an unenforceable non-compete, a missing required notice, or conflicting at-will language.
4. **Find a professional if needed.** The skill points to regulators for a referral service, including the state bar in the US, the SRA/Bar Standards Board in England & Wales, and the Law Society in Scotland, NI, Ireland, Canada or Australia.
5. **Work from a draft meanwhile.** Claude is told not to output "Clear to send" without an explicit yes, but a marked draft flagged for attorney review is allowed.